**Comparing a Claude account with Vertex AI sign-in**

A cloud architect is piloting Claude in Office with two groups: one signs in with Claude accounts, and the other reaches the model through Vertex AI. For her design notes, she needs to know what each laptop ends up holding.

Claude for M365 stores the sign-in credential in local storage on the user's device, and its form depends on the sign-in method. With a Claude account, the add-in stores an access token along with a refresh token, which it uses to obtain a new access token.

With Vertex AI, the add-in stores a Google refresh token that has the `cloud-platform` scope. It also stores the OAuth client ID and client secret that the administrator configured, so those values end up on each device that signs in through Vertex AI. Claude for M365 doesn't encrypt these stored credentials.